**Q: If I say "log my call" and there's no recording, will the Common Room plugin just work it out from my calendar invite?**

No. The call-prep skill in the Common Room plugin tells Claude never to infer what happened from the calendar entry alone. When a seller asks to log a call, the skill looks for a source in a fixed order. It starts with the transcript or call analysis from a `~~conversation intelligence` connector (Zoom, Gong), if one is connected. Next is call recording activity in Common Room, and after that the seller's own notes. If none of these exists, the skill has Claude ask the seller for notes.